People who can find an organization on their own, and join it or ask to join, are those whose email domain is marked "Discoverable" in the admin list of domains. The Compliance API's effective organization settings response reports those domains in `discoverable_domains`. Invitations have a separate list, called "Allowed email domains" in Claude Team and Enterprise. That list is not always exhaustive, since certain Claude Console organizations may invite people from other domains as well. Its name in the same response is `allowed_invite_domains`.